**Why a member's model selection persists, then resets**

A Claude Enterprise member switches to another model mid-conversation, and their next conversation opens on that same model. Later the selection disappears without the member touching it. Both events are expected. Members are free to pick a model in their own conversations, and the pick follows them to the next one. What clears it is a change to the model that the organization has chosen as the starting point for new conversations, known as the organization default.